**Token counts on the Anthropic SDK span**

The SDK span is the OpenTelemetry span that the Anthropic SDK emits in the application. For a Messages API request, its token counts are the ones that the response reports. As a result, a request that fails or is canceled can leave the SDK span with counts lower than those on the Claude API's span, or with no counts at all.